**Claude Tag sessions that run without the server-side review**

When Anthropic has not enabled auto mode's server-side classifier review for your Claude Tag sessions, the ones served by Claude Code self-hosted runners (public beta for Team and Enterprise plans) can proceed without it. No change to your configuration is called for in that situation. With v2.1.341 or later on both runner and session, the runner's `auto mode server check` log line can then read `off reason=set_by_server` or `off reason=anthropic`.